Hours before a demo, the developer of a laundromat-management app finds that new agent sessions won't start. There's no time for a full diagnosis. He needs a change that gets sessions created again.

The response has status 400 and the error code `async_tools_unsupported`. In Claude Managed Agents (beta, header `managed-agents-2026-04-01`), that code covers two messages at session creation:

- `does not support async tools`: the model named in the message lacks support.
- `is not available for this session`: Anthropic doesn't offer async tools to the caller or for this configuration, or has stopped offering them.

Omitting the `async_tools` field (`asyncTools` in Java and PHP, `AsyncTools` in C# and Go) resolves either one, and the session is created without async tools. To keep the feature, choose a supported model in the first case or contact support in the second.